`baseline/`, at the full path `.claude/hillclimb/<flow>/baseline/`, receives a Claude eval runner's output when the project has no results layout yet. Here `<flow>` stands for the flow being evaluated. If a hillclimb loop is run afterward, it creates `v1/`, `v2/` and further directories as siblings of `baseline/` inside that same parent. A team with an existing layout it prefers can keep using it.